The Meta-Framework (Skill 9) of the scientific-problem-selection skill, in the bio-research plugin of Anthropic's knowledge-work-plugins repository, lists ten key principles, each ranking one approach above another. They are systematic over ad hoc, iterative over linear, documented over mental, integrated over fragmented, living over static, thoughtful over fast, honest over optimistic, prepared over surprised, flexible over rigid, and passionate over obligatory. It gives each a brief rationale, such as "Writing forces clarity" for documentation and "Rigor protects against wishful thinking" for honesty.